**Q: I assumed I had to install Node.js and the Claude Code CLI before the desktop app's Code tab would work. And once the app is installed, I can type `claude` in my terminal, correct?**

Neither assumption holds. The Claude desktop app includes Claude Code, so the **Code** tab works without Node.js and without the CLI (the command-line version of Claude Code). Install the app, sign in with your Anthropic account, and open the tab.

The bundled copy doesn't stand in for a terminal install, though. If you want the `claude` command in your terminal, install the CLI separately. You can skip that step if the graphical interface is all you plan to use.